**Q: My script lists Claude Tag channels with `include_inherited=true` and now and then gets a 503. Is my request malformed?**

That status doesn't point to a malformed parameter. To return inherited values, the Claude Tag API (beta, Claude Enterprise only) works from several levels of settings, such as the channel, its workspace and your organization's Slack defaults. If `include_inherited` is `true` and the API can't read one of those levels, it responds with `503`. Send the same request again. A bad value for the parameter, such as a non-boolean, produces a `400` instead, so your script can retry on `503` and treat `400` as a request to fix.